**Q: I'm new to MCP proposals. One maintainer likes my idea. Is that enough to get it formally reviewed, and does having a sponsor mean it's approved?**

Individual enthusiasm isn't sufficient, because sponsorship comes from a group. SEP-3398, the Model Context Protocol (MCP) release cycle proposal accepted on 2026-10-14, requires a SEP (an MCP proposal) to be sponsored by a Working Group or by the Core Maintainer group before formal review. A named representative then acts on that group's behalf.

Sponsorship is also not approval. It means the group supports bringing your proposal to review. Formal acceptance is a separate decision, so a sponsored SEP is not yet an accepted one.